# How to reduce Claude 2.1's reluctance on long context retrieval questions

This technique comes from Anthropic's article of December 6, 2023. At the time, Anthropic described the recently launched Claude 2.1 as its state-of-the-art model, with a 200K token context window equal to around 500 pages of information, and said the window needed some careful prompting to be used effectively.

**When it applies.** Anthropic found that the edit changed outcomes in cases where Claude 2.1 was capable of giving an answer but hesitant to do so.

**Steps.**

1. Give Claude 2.1 the long document and the retrieval question.
2. Add this sentence to the start of Claude's response, so that it is the opening of the reply:

```
Here is the most relevant sentence in the context:
```

**Why it works.** By Anthropic's explanation, the sentence directs the model to look for relevant sentences first. That overrides Claude 2.1's reluctance to answer on the strength of a single sentence, especially one that appears out of place in a longer document.

**Results Anthropic reported.**

- On the needle-in-a-haystack evaluation, which asks a model to recall one sentence embedded in a long document, Anthropic's internal run showed Claude 2.1's score climbing from 27% to 98%. Anthropic described this as near complete fidelity throughout the 200K context window.
- The revised prompt also improved performance on single-sentence answers that were not out of place. On the Yahoo/Viaweb example, where the answer was a line already present in Paul Graham's essay about Viaweb, Claude 2.1 achieved 90-95% accuracy.